**Can Claude Code tell me how I've been using it?**

*I've been on Claude Code for a while now and have a nagging feeling I keep hitting the same snags and missing features. Is there any kind of usage review?*

Run `/insights`. It generates an HTML report that analyzes your recent Claude Code sessions on the machine you run it on. The report covers which projects you work in, how you use Claude Code, where things go wrong, and which features to try, so it speaks to both of your concerns.

Two limits apply. The analysis draws on recent sessions from the current machine, and the command is not available in cloud sessions.